**A Slack front end for a Claude Managed Agents data analyst**

The Claude Cookbook recipe "Build a Slack data analyst bot with Claude Managed Agents", published on April 8, 2026, shows how to put an existing agent behind a chat interface. The agent is the data analyst created in the Cookbook's `data_analyst_agent.ipynb` notebook. The chat layer is written in Python with Bolt for Python, Slack's official framework for building apps. Someone in a channel mentions the bot, asks a question and attaches a CSV, and a narrative report comes back in the thread.

A mention moves through three stages. First the bot uploads the CSV and starts an agent session, which is the run in which the agent works on that thread's question. Next it streams the agent's progress into the thread. Finally it posts the finished report. When the user replies with a follow-up, the conversation continues in the same session.

The recipe separates what is long-lived from what is created on demand. The agent, identified by an ID and an integer version, and its environment, identified by an ID, already exist, and the bot reuses them so that nothing has to be provisioned again when the bot restarts. Sessions are created per mention, and each one can be opened in the Console under Sessions to watch the full trace.

Follow-ups depend on a small lookup table. The bot keeps an in-memory dictionary from Slack's thread timestamp, `thread_ts`, to the session ID, and it leaves sessions open for replies. A production deployment should persist that mapping and archive sessions once their threads go stale.